On claude.ai, including Claude Desktop and the mobile apps, an Inference hooks denial (a block issued by a Claude Enterprise organization's AI security server) is cleared by editing. The user edits the denied message, or an earlier one, rather than sending a corrected copy as a new message. Starting a new chat also works. Attachments need attention: on the web and in Claude Desktop, the edit resends the message's attachments unless the user removes them.